Two calls sent from the same restricted sandbox to the Claude API can end differently, one accepted and one rejected. For Claude Managed Agents (beta) cloud environments with `limited` networking, the API looks at what each call does and at the organization that owns its key, and it rejects fewer calls before December 14, 2026. Handing the agent a Claude API key or access token is ruled out in every environment, vaults included. For sandbox code to make such calls at all, `allowed_hosts` must let it reach `api.anthropic.com`.